Some government work does not require FedRAMP authorization, and Anthropic names a product for those cases: Claude Enterprise. According to the company's Claude for government page, that plan lacks FedRAMP authorization at the time of writing. Agencies whose use does call for FedRAMP High are offered Claude for Government, which Anthropic says is not at full feature parity with the Enterprise plan.